During a phone call, a client asks an unexpected question and the adviser answers off the cuff. A trainee listening in wonders which rules reach unscripted talk like that. The SEC compliance checklist in Anthropic's Claude for Financial Advisors plugin, which reflects the rules as of July 2026, lists three exclusions from the definition of advertisement in Rule 206(4)-1, the Marketing Rule: extemporaneous live oral communications, information in regulatory filings, and most one-to-one communications without hypothetical performance (backtests, projections, targets). The improvised answer falls under the first exclusion. It still carries obligations, because the checklist says the antifraud duties of Section 206 apply to all of an adviser's client communications, advertisement or not. Those duties are to make no untrue statements, to make no misleading omissions, and to disclose conflicts.